**Q: I'm new to blogging and my openings always fall flat. How does the `content-creation` skill in Anthropic's marketing plugin want an intro written, and how should the middle of the post be organized?**

An introduction has three jobs under this skill. It hooks the reader with a question, a statistic, a bold claim or a relatable scenario; it states what the post will cover; and it includes the primary keyword, the main search term for the piece.

For the middle, each body section gets a descriptive subheading at the H2 level, with H3 headings for any subsections. A section should carry one core idea and support it with evidence, examples or data.